`rm notes.txt` fails because its first word is not among `ls`, `cat`, `echo`, `pwd`, `grep`, `find`, `wc`, `head` and `tail`. `echo $HOME` fails because a later token starts with `$`, and a leading backtick has the same effect. Standalone `&&`, `||`, `|`, `;`, `&`, `>`, `<` and `>>` fail too, as do empty commands and those `shlex.split` cannot parse. Yet `cat data.txt|grep x` passes, since the tokenizer leaves `data.txt|grep` whole. These are the verdicts of `validate_command`, Anthropic's sample Python function for the Claude API bash tool, which does not serve as an enforcement boundary.